**`client.beta().memory_stores().memories()` in the Anthropic Rust SDK**

`client.beta().memory_stores().memories()` is the beta client in the Anthropic Rust SDK (anthropic-sdk-rust) for the memories held inside a memory store. It has five methods: `create`, `retrieve`, `update`, `list` and `delete`. The `create` method takes a `MemoryCreateParams` value and sends `POST /v1/memory_stores/{memory_store_id}/memories`. Awaiting the call returns a `BetaManagedAgentsMemory`.

```rust
// params: MemoryCreateParams
client.beta().memory_stores().memories().create(params).await
// returns BetaManagedAgentsMemory
```